**Q: I'm the Microsoft 365 admin. What's the procedure for rolling Claude for Outlook out to our staff?**

Use the Microsoft 365 Admin Center at https://admin.microsoft.com:

1. Go to Settings, then Integrated apps.
2. Search Microsoft AppSource for "Claude for Outlook".
3. Deploy it to the whole organization or to specific people; Microsoft's deployment guide covers the assignment options.
4. Grant Microsoft Graph admin consent, so that users aren't each prompted for it.

One caveat: if your admin role is activated through Microsoft Entra Privileged Identity Management (PIM), deployment from Integrated apps fails. Use an account whose required role is permanently active instead.